**Anatomy of a batch request**

In Claude's Message Batches API, the unit of work is a wrapper around an ordinary Messages API call. The Anthropic Python SDK names the wrapper `Request`, and it has two parts: a `custom_id` that labels it and a `params` object that describes the call.

Because `params` belongs to the individual request, settings such as `model`, `max_tokens` and `messages` are stated per request. A single submission can therefore hold unrelated prompts. The program below builds one `Request` per topic and sends them together:

```python
import anthropic
from anthropic.types.message_create_params import MessageCreateParamsNonStreaming
from anthropic.types.messages.batch_create_params import Request

client = anthropic.Anthropic()

prompts = ["Explain how tides work", "Outline the history of paper"]

message_batch = client.messages.batches.create(
    requests=[
        Request(
            custom_id=f"topic-{i}",
            params=MessageCreateParamsNonStreaming(
                model="claude-opus-5-6",
                max_tokens=16000,
                messages=[{"role": "user", "content": prompt}]
            )
        )
        for i, prompt in enumerate(prompts)
    ]
)
```

The `requests` argument of `client.messages.batches.create` takes the whole list, and the returned object exposes `id` and `processing_status`.

What may go inside `params` is most of the Messages API. Vision, tools and caching are all supported in batches. The exceptions are specific:

- `stream` can't be set.
- `speed` can't be set.
- `fallbacks` can't be set.
- `max_tokens: 0` is not allowed.
- Async tools can't be used, which covers the wait tool and `status` on a `tool_result`.

The last item is narrower than it may first appear. Tools in general work in a batch request, and only the async kind is excluded.

The list of requests has a limit as well: one batch accepts up to 100,000 requests or 256 MB.